Five files must be in place before the final protocol can be assembled by Anthropic's clinical-trial-protocol skill (healthcare plugin, anthropics/healthcare repository). Three carry protocol text: `waypoints/02_protocol_foundation.md`, `waypoints/03_protocol_intervention.md` and `waypoints/04_protocol_operations.md`. Two carry metadata: `waypoints/intervention_metadata.json` and `waypoints/02_protocol_metadata.json`. The second metadata file has an extra condition, since it has to show `step_4_status: "completed"`. These are the prerequisites of the skill's Step 5, the concatenation subskill.